An account manager hears that the internal notes on a quote include a cheaper way to make the customer's part. She would like to paste the idea into her cover email to help win the job.

The geometry estimate contract in the claude-for-manufacturing plugin (anthropics/claude-plugins-official) rules this out. Such ideas sit in `cost_down_proposals`, an optional list in which each entry has `idea`, `why` and `what_it_would_change`. The list is internal only. It never goes on the customer quote and is never offered to the customer, because a cheaper method is an idea for the estimator.

Proposing a design change back to the customer is a different workflow with its own gate, and that workflow is not built. The same limit covers the whole geometry estimate, which is an internal estimating aid and never goes to a customer.